**Q: Finance says our helpdesk bot costs more per conversation since we switched Claude models, yet resolution quality looks flat. We changed nothing but the model ID. How is that possible?**

Changing nothing else may be the cause. Prompt text written for an older Claude model makes a newer one over-work, and the extra effort shows up on the bill. Anthropic measured this in a support-desk evaluation: prompts carried to the newer model without an audit cost noticeably more per ticket, with no change in accuracy. The audited versions were cheaper, and in one migration they were also more accurate. That accuracy gain came from a single migration, so treat it as possible, not promised. Audit the prompts for dated text, then compare cost and accuracy per ticket on your own eval.